**Q: Does the analytics summary tell me how many people used Claude in Slack? Which fields do I look at?**

Get Activity Summaries (`GET /v1/organizations/analytics/summaries`) reports Slack usage of Claude Tag in three fields on each day's entry. `claude_tag_daily_active_user_count` is the number of Slack users active in Claude Tag on the requested day. `claude_tag_weekly_active_user_count` covers the 7-day rolling window, and `claude_tag_monthly_active_user_count` covers the 28-day rolling window. All three are optional numbers that can be null, and they are left out on deployments that do not offer Claude Tag reporting. The endpoint is available to organizations on a Claude Enterprise plan and needs an API key with the `read:analytics` scope.